**Handoff memo: open items on the transcript summarizer's Resumable Messages work**

To the engineer taking this over: the summarizer calls `claude-sonnet-5-6` on the Claude API, and long summaries stop at `max_tokens`. The prototype enables Resumable Messages, a beta (header `resumption-2026-10-08`) that returns a token in `stop_details.resumption` so a paused turn can be resumed with another request. Four items remain, and each depends on rules the feature defines.

**Queue delay.** The prototype saves the token and resumes whenever a worker is free. A resumption token has a lifetime, so the longest queue wait has to be compared with it. The token is also subject to a size limit, which should set the width of the column that stores it.

**Mid-turn configuration.** Workers rebuild each request from current settings, so a deploy could alter a field between two requests of one turn. Resumable Messages specifies which fields are allowed to change, and every field we send needs checking against that.

**Cost report.** Finance counts one request per summary. A paused summary takes more than one, and the feature's dedicated pricing rules determine how the requests of a turn are billed. The report needs redoing on that basis.

**Roadmap.** Two proposals would move nightly jobs to the Message Batches API and adopt message threads. Each combination with Resumable Messages has its own rules, so neither should be scheduled until those are reviewed.

One thing is already settled: we log `incomplete_content`, the list showing the unfinished block, and never send its items back in `messages`.